# How Prosper Global Tested Claude's Severity Grading

Prosper Global, a global humanitarian organization, grades the severity of community reports received through CARM, its Community Accountability Reporting Mechanism. Its method for testing whether Claude could propose those grades can be laid out as four steps.

**Set the failure conditions first.** Nayid Orozco, AI Solutions and Delivery Manager at Prosper Global, said a model would have been disqualified by ambiguity about data use or by any sign that it would confidently invent things on sensitive content. "We tested by running real cases through it and checking the output, not by taking it on trust," he said.

**Compare against existing human grades.** A CARM colleague put 20 real feedback cases through Claude using the team's standard guidance and set the results beside the grades humans had originally given. The two agreed in about 75% of cases.

**Study the mismatches.** Orozco called the disagreements the most useful part of the exercise. Some came from genuine ambiguity in the rubric, and a few led the team to ask whether the original human grade had been right. He said the test supplied a baseline for automated grading and also served as an audit of the team's own consistency. What gave the team confidence to continue was that the divergences were "explainable and instructive, not random."

**Address inconsistent grades by tightening the guidance.** Early on, the CARM team found that Claude sometimes gave a different grade when the same case was run again. The team refined the grading definitions and the guidance provided to Claude, after which the system produced more consistent and accurate classifications.